Letting GitHub Actions runs exchange their identity tokens for Claude API access takes three Anthropic resources: a registered federation issuer, a service account and a federation rule. The issuer and rule values are identical whether they are typed into the Claude Console or sent to the Admin API. In the Console, a Workload Identity Federation wizard creates all three. It opens from the **GitHub Actions** tile after clicking **Connect workload** on the Workload identity page (`platform.claude.com/keys/workload-identity`).